**I thought I had to post a `user.tool_result` after every bash or file call my Managed Agents agent makes. Do I?**

Only in one kind of setup. In Claude Managed Agents (beta), `user.tool_result` is for sessions whose environment is `self_hosted`. There, your integration carries the responsibility of supplying the results for `agent_toolset` calls. A session in any other type of environment does not use this event.

Even when self-hosting, you may never write the event by hand, because the SDK helpers and the CLI provide these results automatically. It becomes your code's job when your self-hosted integration uses neither. Custom tools are a different case: their responses go in `user.custom_tool_result`.